# How to test a `wag` credential in Claude Managed Agents

A workload authorization grant (WAG) lets an agent in Claude Managed Agents call an OAuth-protected MCP server under its own identity. The feature is in beta, is available by request, and is configured by adding a credential of type `wag` to a vault.

A successful create response shows only that the credential was stored. Creating it sends nothing to the MCP server, and the validation endpoint for OAuth credentials doesn't support the `wag` type. To learn whether the setup works, run a session.

1. Start a session that references the vault holding the credential.
2. Send a message that the agent can only handle with one of the server's tools. For a ticketing server, you might ask it to look up a ticket.
3. Confirm the tool call if it requires approval.
4. Read the session's events. An `agent.mcp_tool_result` event that holds the tool's output means the call succeeded.
5. If the MCP server offers logs or a dashboard, verify that the call is listed under the agent you expected.

When step 4 shows an error instead, the event tells you at which stage the failure happened:

- **A `session.error` event** means the problem arose while connecting. The turn carries on, but without that server's tools. The type `mcp_authentication_failed_error` indicates a refused grant or token, and `mcp_connection_failed_error` indicates that the token endpoint was unavailable.
- **An `agent.mcp_tool_result` event with `is_error` set** means the problem arose during a tool call, when Anthropic couldn't get a valid token or the MCP server rejected the token. The field is spelled `isError` in the Java and PHP SDKs and `IsError` in the C# and Go SDKs.